Should the next request resend Claude's content as-is, or supply tool output? On the Claude API the answer depends on why the turn stopped. When an Anthropic-run server tool is held back because Claude also called one of the application's own tools, the API needs `tool_result` blocks for those client calls, and it signals this with `stop_reason: "tool_use"`. When a lengthy turn simply interrupted the API's server-side loop, passing the response back unmodified continues it, and that case carries `stop_reason: "pause_turn"`.